**Finished with Alice's vault? The ID is all you pass**

Creating a vault for MCP credentials in Claude Managed Agents (beta) involves a `VaultCreateParams` builder, but archiving one from Java is shorter: one call, given the vault's ID. With a client from the Anthropic Java SDK and the `vault` object from the earlier create call, the method is `client.beta().vaults().archive`.

```java
var client = AnthropicOkHttpClient.fromEnv();
client.beta().vaults().archive(vault.id()); // ID looks like "vlt_01ABC..."
```